**Someone asked: in the Claude API beta, how do I look at the history of a memory store, and is there a way to redact an old version?**

The Claude API beta has three endpoints for memory versions, all nested under the memory store. List Memory Versions and Retrieve a Memory Version are GET requests, and Redact a Memory Version is a POST to the version's path with `/redact` added.

```
GET  /v1/memory_stores/{memory_store_id}/memory_versions
GET  /v1/memory_stores/{memory_store_id}/memory_versions/{memory_version_id}
POST /v1/memory_stores/{memory_store_id}/memory_versions/{memory_version_id}/redact
```

Deleting a memory is a separate operation on a different path. Delete a Memory addresses the memory by its `memory_id` under `memories`, not under `memory_versions`:

```
DELETE /v1/memory_stores/{memory_store_id}/memories/{memory_id}
```